**Forty years of auction catalogs**

An antiques auction house wonders whether a language model could absorb the voice of its old lot descriptions through extra training. Some of those descriptions repeat dated assumptions about which makers matter.

The technique in question is fine-tuning, in which a pretrained language model receives further training on additional data. The model then starts to represent and mimic the patterns and characteristics of that dataset. This makes fine-tuning useful for adapting a model to a specific domain, task or writing style. It is also the reason for caution: the data, and its potential impact on the model's performance and biases, need careful consideration, so the archive's dated assumptions deserve review first.

The Claude API does not currently offer fine-tuning. The auction house can ask its Anthropic contact about exploring it.